**`fork` keeps thinking blocks**

`fork` on the SDK message thread helper (message threads are a beta feature that stores a Claude conversation server-side) carries the conversation over with its `thinking` and `redacted_thinking` blocks intact, so it cannot be used to drop them. That matters when `system` or `tools` change: on Claude Fable 5.2 and 5.1, Claude Mythos 5.2 and 5.1, Claude Opus 5.6 and 5.5, Claude Sonnet 5.6 and 5.5, and Claude Haiku 5.5, the blocks become invalid and the create request can return a 400. The alternative is the helper's `params`: remove the blocks from `messages` and start a new thread.